**Create workspace or follow the already-linked procedure?**

Creating the linked workspace is the step that connects a platform's customer, their bucket and any key under Enterprise Frontier Safeguards (EFS) on Claude Platform. The route depends on what the customer has today. With no linked workspace yet, the platform creates a new one and moves any existing traffic into it. A customer whose workspace is already linked is handled through the separate procedure for workspaces already linked to a customer.